**Specter: company research inside Claude**

Specter is a plugin in the Claude marketplace, where it appears under the heading "Company discovery & research." It lets a user discover and research three kinds of subject, namely companies, founders and investors, and the work happens directly in Claude. The material behind it is Specter's proprietary data together with what Specter calls live signals.

The marketplace listing names three purposes for the plugin. A user might be trying to find a next investment, to identify promising hires, or to build a targeted prospect list. These goals differ, but each is a search for particular companies or people.

On the discovery side, Specter's listing says that the plugin helps users spot three things: founders who are building in stealth, companies that are growing fast, and investor interest as it emerges. The three items line up with the three subjects the plugin covers, with one about founders, one about companies and one about investors.

Finding a business is a separate matter from reaching the people who run it, and the listing addresses the second problem through a feature it calls network tracking. According to Specter, network tracking shows a team's connections to the people behind a business and helps the team find warm introduction paths, meaning routes to those people that run through existing connections.